CloudWatch Logs and CloudWatch Metrics are two observability signals in Anthropic's archived riv2025-long-horizon-coding-agent-demo, an agent that runs on AWS Bedrock AgentCore. According to the repository's LEARNINGS.md, the logs work only after two fixes: `logs:*` IAM permissions, and a `-DEFAULT` suffix on the log group name in the OTEL configuration that controls log export. The resulting log group is named as follows, where `<RUNTIME_ID>` stands for the AgentCore runtime ID:

```
/aws/bedrock-agentcore/runtimes/<RUNTIME_ID>-DEFAULT
```

The heartbeat metric has a separate requirement, namely `cloudwatch:PutMetricData` in the CDK policy.